**Two signals already paid for, one still to buy**

A team cutting the cost of a Claude app against an eval has usually repeated its baseline already to set the noise bar. Those transcripts show what share of tokens is output and how many turns a task takes. They cannot show how the workload reacts to effort, so the team runs the old model once or twice more at another effort setting, which is cheap. All three readings are taken before any money goes into the grid of model tiers and effort levels, and together they are called the round-0 diagnostic.